# Worked example: two expiry warnings in the Claude for Government web portal

Dana has a Claude for Government account, and her agency uses both available time limits on sessions (a session is what a sign-in creates). The first limit is the idle timeout, the period of inactivity after which a session expires, which an agency or organization can change with the **Session idle timeout** setting. The second is a maximum session length, which an agency or organization can set in addition.

**Morning.** Dana makes changes in the web portal without saving and steps away. On her return, the portal is warning that her browser session is about to expire, a warning that exists so unsaved changes aren't lost. The idle timeout is the one approaching, so the warning offers **Stay signed in**. She selects it and keeps working. Had she stayed away past the timeout, the tab would have prompted her to sign in again.

**Later.** After a long stretch of steady work, Dana sees another warning, this time with no **Stay signed in** button. Her session is nearing the maximum session length, which ends a session even when it has been in use the whole time. Dana saves her changes before the session ends.

**After expiry.** Dana selects **Reload** and signs in, which brings her back to the page she was on. In the **Sessions** tab, the expired session is gone, because sessions that expire by either limit drop off the list automatically.